Model support for service tiers, the legacy Claude API feature that includes Priority Tier, covers a select list. Through the Messages API, that list is Claude Fable 5, Claude Opus 4.8, Claude Opus 4.7, Claude Opus 4.6, Claude Opus 4.5, Claude Sonnet 4.6, and Claude Haiku 4.5. Choosing one of these models is not enough for prioritized handling. Priority Tier also needs a commitment, which is tied to a specific model version and which Anthropic no longer sells.